**`glab mr` recognition and `/install-github-app` in GitLab repositories**

`glab mr` commands were recognized by Claude Code starting with 2.1.259 (September 2, 2026). The recognized set was:

```
glab mr create/merge/close/reopen/note/update
```

GitLab merge requests (MRs) then showed as `MR !N` in the collapsed tool summary and refreshed the footer MR badge. `/install-github-app` also improved: run inside a GitLab repository, it explained that it is GitHub-only and pointed to the GitLab CI/CD docs.